**Before I add Pagespool's Color Palette Generator to Claude: am I correct that it bundles two pieces, and that one of them talks to an outside host?**

Correct on both counts. The "What's included" part of the Color Palette Generator listing in the Claude marketplace names two components. The first is "Pagespool for pastel", which connects to `api.pagespool.com`. The second is named `color-palette-generator`, and its description says to use it when someone asks which colors go together or what color something should be. Of the two, "Pagespool for pastel" is the one listed with a host to connect to.